**How many server-side Claude tools does Amazon Bedrock offer?**

One out of five. Bedrock lacks web search, web fetch, code execution and the advisor tool, the last of which is a beta confined to the Claude API and Claude Platform on AWS. The tool that remains is tool search, which is also the only server-side tool with general availability on all five platforms, Vertex AI and Microsoft Foundry included. Callers of the `bedrock-runtime` endpoint must send it with the InvokeModel API, because Converse does not accept it.